**Q: Checking my notes before a meeting: for private credit, Anthropic's "The AI Investment Firm" has amendment and waiver requests compared with the original terms. Correct?**

Correct. The guide names covenant and borrower monitoring across the book as the process distinctive to private credit firms, and it specifies that each amendment and waiver request is read against the original terms. That monitoring is listed separately from the recommended starting points. For where a private credit firm should begin with Claude, Anthropic lists three pieces of work: financial spreading, the credit model and the credit memo. All of this appears on the guide's "Key implementations by strategy" page.